The estate-and-tax-brief skill in Anthropic's Claude for Financial Advisors plugin tells Claude to use judgment on dollar size and consequence when ordering flags inside each priority tier (High, Medium or Low). Its illustrative example pairs a $50k titling gap with a $5M unfunded trust: both are "High" by category, but the advisor should see the larger one first. If a comparison can't be made because estate-plan or account data is missing for an account or trust, Claude is to say so explicitly instead of silently omitting the item.